"Edit for clarity" was one of Descript's hard-coded AI pipelines for video editing. It chunked a script, sent it to a large language model and batch-applied the cuts. Such pipelines worked for their specific use cases but broke down at the edges: a user who wanted only a few paragraphs edited, or wanted the edits placed in a new composition, could not be accommodated. Rachel Bloch Mellon, Head of AI Engineering at Descript, said that "even with an open prompt box, it just wasn't going to work."